An intern at a sports-league scheduling company has a Windows desktop. He signed in to Anthropic's command-line tool in a Linux terminal on that PC, yet the script he launches from the Windows side behaves as if he never signed in.

The tool is the `ant` CLI, used with Claude Managed Agents self-hosted sandboxes (beta) to run the worker and, from your own machine, to create sessions and read queue stats. On Windows it can be installed inside Windows Subsystem for Linux (WSL) with the curl command:

```bash
curl -fsSL https://platform.claude.com/install/ant.sh | sh
ant --version
```

The rule he missed concerns where the code runs. After signing in with the CLI inside WSL, run your code inside WSL as well, so that it finds the sign-in. He launches the script from the WSL terminal instead.